**Q: My Claude Code mod provides a noun that other mods call. Can one of its methods yield results gradually, and can a hook tell which subagent made the call?**

Yes on both counts, since Claude Code 2.1.333 (November 30, 2026). That release added streaming methods to the nouns that mods provide. Write the method as an `async function*`. A second parameter with no default is handed `{ signal }`, so leave the default value off that parameter if you want to receive it.

To identify the caller, read `next.origin` on the noun's events. The release added `agentId` and `tool_use_id` there, so a hook can tell which subagent or which tool call asked.